**When `workflow_run.status_running` is sent**

`workflow_run.status_running` arrives on two occasions in Claude Managed Agents (beta): when a workflow run (an execution of an agent-written program) begins its work, possibly a while after `workflow_run.created`, and whenever it resumes from a pause at the session's budget. A resume that follows an interrupt might not produce it. For a run that begins in the idle (paused) state, `workflow_run.status_idle` might come before it.